Overnight, a bioinformatics researcher left Claude reworking an analysis pipeline on her department's Linux server. In the morning the work had stopped partway. Her laptop had slept, but earlier jobs on another server had survived that, so she suspects something about this machine.

One thing to check is whether the host has a time limit. In a Claude Desktop SSH remote session, the Claude Code engine runs on the host and normally finishes the current turn, Claude's work until it finishes responding, even when Claude Desktop is disconnected. Linux hosts with a time limit are an exception: the engine ends at the limit, so a turn that is still running at that point can be lost.

She can ask whoever manages the setup whether a time limit applies to this Linux host, and allow for it when she hands Claude a long task.